A museum educator is assembling an AR effect for visitors. She wants a background track and some ready-made pieces, and she isn't sure what the recommended way of doing certain things is in Snap's editor.

The Lens Studio AI extension, offered in the Claude marketplace, covers both needs according to its listing. It can search and install packages, music, and assets from libraries, so she could ask for a track or an asset and have it added. It can also query Lens Studio's knowledge base for help and best practices, which is where her how-to questions would go. Lens Studio is the application for making Lenses for Snapchat and Spectacles. She must launch version 5.15 or later before installing the extension, which requires an active session to connect properly.